**Q: Does mcpdod time out eventually? How do I find it and shut it down?**

Only when it has nothing left to hold. `mcpdod`, the background daemon of the MCP Inspector v2 mcpdo tool, exits by itself about 60 seconds after its last connection closes. It has no maximum lifetime, so a single open connection keeps it running indefinitely.

The daemon sets its process title to `mcpdod`, which makes a stray one easy to locate. The first command below finds it and the second stops it:

```sh
pgrep mcpdod
mcpdo daemon stop
```

Sending the process `SIGINT` or `SIGTERM` also stops it.